A university administrator set up his library staff's custom role with chat on and the combined chat-and-Cowork experience off, and he assumes it will stay that way. It may not. On Claude Enterprise plans, custom roles control features for members whose role is "Custom," and some organizations have a deprecation date for the separate chat and Cowork experience.

After that date, Cowork, Cowork in the cloud, and "Chat and Cowork unified" are no longer separate role capabilities. Custom role members with Chat in any of their roles will have unified Claude, including its agentic capabilities, even if "Chat and Cowork unified" or "Code execution and file creation" was turned off. The library staff have Chat, so they would get it. He can find his date in the email sent to the organization's admins.